Someone who wants to know right now what regulators have put out since the previous check, limited to the items that clear their own materiality threshold (their bar for what matters), can run an immediate check of regulatory feeds in Claude Cowork. The Regulatory Legal plugin, a practice-area plugin for legal teams, provides this as the skill /reg-feed-watcher.